The values file is open, the encrypted database copy is downloaded, and a new operator at a harbor crane-scheduling service doesn't know where to load it without touching live data. The service runs self-hosted Claude Managed Agents on Kubernetes.

A backup test uses a second database, and two steps prepare it. First, look up the connection string in the server values file under `migrate.database.url`. When that value isn't set, read `database.url` instead. The string names the `<database>` and `<role>` that the next step needs.

Second, a database administrator connects to the `postgres` database and creates the target, owned by that role:

```sql
CREATE DATABASE <database>_restored OWNER <role>;
```

The backup is then loaded into `<database>_restored` while the deployment keeps running. Never start a server on this database, because it would rerun the backup's unfinished turns.